# Email to the identity team: preparing SSO for our agents console

**Subject:** Identity provider work for the self-hosted Claude Managed Agents console

Hello,

We run a self-hosted Claude Managed Agents server at `https://cma.example.com`, and developers want to use the browser console that it serves. Everyone signs in to that console through our identity provider by clicking **Continue with SSO**. The server API key is no substitute, since the console does not accept it. Today the console says that logging in isn't set up on this server, which means an administrator has yet to do the one-time sign-in setup.

**No new application is needed.** The console signs people in through the application registered for the terminal login, the one that lets developers log in from a terminal. Single sign-on and that terminal login have to be in place before anything else.

**What we ask of you.** Please add `https://cma.example.com/` to that application as a second redirect URI, and keep the trailing slash. Please also allow the origin `https://cma.example.com` for cross-origin (CORS) requests. Finally, send us the application's audience value.

**What we will do with the audience.** The server's issuer entry has a list named `audiences`. The console checks every token against the first entry in it, so we will move this application's audience to the top.

**Why the address is HTTPS.** Console sign-in over plain HTTP works only at `localhost` or `127.0.0.1`. Our developers connect from their own machines, so we are placing a proxy that terminates TLS in front of port 8400. That part is ours; you only need the HTTPS address above.

Thanks,
Platform team